**Q: As an admin on our Claude plan, I'd like to see what skills people have been making and passing around. Can I read through them somewhere?**

You can see that they exist and check their status, but you can't read them there. In a Claude Team or Enterprise organization, go to Organization settings > Plugins & skills and open the "Inventory" tab. For skills and plugins that users created or shared, it shows metadata, sharing status, and scan status. It doesn't show their contents. The audit log won't fill that gap either, because it records only the share event, not what's inside the shared skill or plugin.